**Did older Claude Desktop versions respect my Blocked setting when a local server's widget called the tool? I remember that working.**

You remember correctly. Before Claude Desktop 19.28495.1, Claude Desktop on 3P refuses a call from the MCP App widget of a user-added local MCP server to a tool that the user turned off or set to **Blocked**. An MCP App is the interactive widget that a server returns in place of plain text, and "user-added" means added under **Settings > Developer** or as an extension.

From 19.28495.1 onward, in a Code session on the device or in WSL, that widget can call its own server's tools with no approval prompt even when you turned them off or blocked them for Claude. Tools that your organization's settings block are refused on both older and newer versions.